**Q: Zoom GraphQL endpoint URL? And is there a playground?**

Yes, there is a playground. The GraphQL reference in the Zoom plugin, a partner-built plugin in Anthropic's knowledge-work-plugins repository, lists two addresses for working with the beta Zoom GraphQL API. The endpoint is `https://api.zoom.us/graphql`, the single URL that receives both queries and mutations from your code. The GraphQL playground sits on a different host, at https://nws.zoom.us/graphql/playground. Keep the two apart in your configuration: application requests go to `api.zoom.us`, not to the playground address on `nws.zoom.us`. The API is in beta and requires signup.